**Three organizations, all offering ZDR to our customers. Do we accept the Platform Zero Data Retention terms once or three times?**

That depends on whether the organizations are linked. Accept the terms in each organization unless they are linked.

Whichever applies, separate eligible traffic from other traffic in all three before you accept anywhere. Accepting in one linked organization can also turn on zero data retention (ZDR) in the others. If you finished separation in only one organization and accepted there, ZDR could switch on in a linked organization whose traffic is still mixed, and end customers (your own customers) who aren't eligible could receive it.